**We finished Phase 1 and it turned up a prerequisite that reorders everything. Did the planning go wrong, or is redoing the brief expected?**

It is expected. The code-modernization plugin's modernize-brief command treats Phase 1 as a pilot and the Modernization Brief as a hypothesis. When a phase's units share one recipe, as in an uplift over many projects or a transform over many similar modules, the entry criteria name one representative unit as the first slice. Whatever the pilot surfaces is meant to revise the brief, whether a delta the analysis missed, a prerequisite that reorders the phases, or an environment fact nobody wrote down. Regenerating afterward is the normal path. The command's stated reason: "Legacy systems hide their surprises in the build and the runtime, not the source."